**Explainer: at what moment does Claude Platform look at a user profile ID?**

The `anthropic-user-profile-id` header carries the `uprof_` ID of the user profile that stands for an end customer. When that ID gets examined depends on the kind of call, and the timing determines where a mistake shows up.

**On every request.** The Claude API, Claude Platform on AWS, Claude Models on Google Cloud (Anthropic managed), and Microsoft Foundry deployments hosted on Anthropic all check the ID each time. A failure produces HTTP `400` with the type `invalid_request_error`.

**Partly at creation, partly later.** A Message Batches call is checked in two stages. Creating the batch examines only the ID's format, unless the workspace has a user profile attached. An ID that is well formed but fails the rest of the check still yields a batch, and each request in that batch then ends with an `errored` result containing an `invalid_request_error`.

**Against a fixed value.** Setting `user_profile_id` in Create Workspace or Update Workspace attaches a user profile to the workspace. From then on, every inference request through that workspace must carry that profile's ID, and the API rejects one with another ID or with none. Attaching has a lasting cost: the profile can be deleted only after the workspace is archived, and archiving can't be undone.

**Not at all.** Claude Managed Agents sessions ignore the header, so their usage isn't attributed to any end customer. A team that serves end customers through Managed Agents should contact its account team.

Code that handles these paths should therefore catch a `400` on direct calls and read the individual results of batches.